When the `ant` CLI needs a newer version of the browser viewer that `ant beta:sessions connect --web` serves, the update consists of compressing the newer build and writing it over the vendored `viewer.html.gz` in the anthropics/anthropic-cli repository. The command for this is:

```sh
gzip -9 -n -c path/to/viewer.html > viewer.html.gz
```

Reproducible output is the reason for the choice of options: it comes from invoking the tool as `gzip -9 -n`.